Four subsidiaries of a furniture group each have a Claude organization under one parent organization. A developer wants a single scheduled job, with a single key, to delete retired catalog projects in all four through Claude's Compliance API, and asks which key will reach that far.

For projects in the new projects experience, the reach depends on how the key was made:

- Keys created at admin.claude.com, and most older keys that work across all organizations, can delete them in any organization under the parent organization.
- A Compliance Access Key created in claude.ai after June 2026 deletes them only in the organization where it was created.

A key from admin.claude.com fits the single-job design. An organization's compliance settings can still refuse a delete: a 403 with `organization_requires_own_api_key` calls for a Compliance Access Key that covers only the project's organization.